**Q: I need a refactor that touches a dozen files. Will Claude Opus 5 finish it, or hand me half-empty functions with TODO comments?**

It should finish. Difficult coding work is where Claude Opus 5 is strongest: multifile features, larger refactors and end-to-end feature work. It completes the full task instead of leaving stubs or placeholders behind.

How you brief it matters. Claude Opus 5 performs best when it receives the complete task specification up front and is then left to run, so write out the whole refactor in the first message.

If you want to measure the gain over prior models, test on a job like this one. Claude Opus 5 also handles easier work such as single-turn edits well, but the difference from prior models is smaller there.